**Q: We use the Entra broker for sign-in on Claude Desktop on 3P. If a laptop's broker is missing or broken, can the user still get in some other way?**

Turn on `browserFallback`, a boolean in the `inferenceIdpOidc` object of Claude Desktop on third-party (3P), since version 2.7032.0. With `inferenceIdpAuthFlow` set to `broker`, it continues the sign-in in the system browser when the OS broker is missing or reports a fault. Register the redirect URIs of both the broker and browser flows, and leave `resource` unset.

Weigh two consequences. After a fallback, the app stores any refresh token that the identity provider returns. And a Conditional Access policy that checks the device can still refuse the browser sign-in.